The skill authoring reference in Anthropic's Small Business plugin lists rules that every built skill inherits. A skill never invents a number; missing data is reported as missing, by name, because owners forward these outputs to banks and accountants. It writes in the owner's vocabulary, not accounting or marketing register. It offers one preferred path plus an escape hatch rather than three options. It names the specific record: "Some discrepancies" is unusable, whereas "USD 412 on the Continental file, line 34" is actionable.